**Step 8 of the Claude for Manufacturing `onboarding` skill**

Step 8 of `onboarding`, the setup skill in the Claude for Manufacturing plugin, captures four things: the standards the plant is certified to, its standard supplier quality clauses, its standard commercial terms, and its approved supplier list by commodity. The `supplier-quote-request` skill builds its candidate list from that supplier list. Claude is told to ask for each existing list as a document rather than reconstruct it in conversation. Where the ERP (NetSuite or Infor M3) is live, Claude is to read the vendor list from it and ask only which vendors are approved for what.